**Q: A colleague mentioned that Kensho is behind the S&P Global - Adaptive Retrieval plugin. Is that correct, and who are they?**

Your colleague is right. S&P Global - Adaptive Retrieval, a plugin listed in the Claude marketplace, was built by Kensho. The plugin's marketplace listing describes Kensho as "S&P Global's AI innovation engine." The plugin carries the S&P Global name and draws on S&P Global data sources, and Kensho is the builder credited for it. What Kensho built takes a natural language query, routes it across S&P Global data sources from Market Intelligence to Energy data, and assembles cited results automatically.